A BigQuery REST result showing `"1.7234567e9"` may be a `TIMESTAMP`, since timestamps arrive as float seconds-since-epoch strings. Likewise `"42"` is how an `INT64` appears and `"true"` is how a `BOOL` appears, because all row values are strings held in `{"v": "..."}` regardless of type. Repeated fields take the form `{"v": [{"v": ...}]}`, and structs nest as `{"v": {"f": [...]}}`. For this reason the bigquery plugin's bigquery-api skill (anthropics/claude-tag-plugins), in its note on cell encoding, says: "Parse with the schema, not by eyeballing."